`GetUIController()`, `GetAnnotationController()`, `GetH323Helper()` and `GetMeetingPhoneHelper()` are Zoom Windows Meeting SDK getters whose names do not follow the common `GetMeeting[Feature]Controller()` form. They provide UI controls, annotations, H.323 support and phone dial-in, in that order. The first two drop "Meeting", `GetMeetingPhoneHelper()` ends in "Helper" instead of "Controller", and `GetH323Helper()` does both. The Zoom plugin in Anthropic's knowledge-work-plugins repository includes all four in its controller list.